`Beta.Messages.New`, called on a client from `anthropic.NewClient()`, sends Claude API requests that manage their own context in the Anthropic Go SDK. Context editing and compaction are both in beta, so the method takes `anthropic.BetaMessageNewParams`. Its `ContextManagement` field describes the edits to apply, and its `Betas` field must name the beta that matches those edits.

```go
client := anthropic.NewClient()
params := anthropic.BetaMessageNewParams{
    Model:     "claude-opus-5-6",
    MaxTokens: 16000,
    Betas:     []anthropic.AnthropicBeta{"compact-2026-01-12"},
    ContextManagement: anthropic.BetaContextManagementConfigParam{
        Edits: []anthropic.BetaContextManagementConfigEditUnionParam{
            {OfCompact20260112: &anthropic.BetaCompact20260112EditParam{}},
        },
    },
    Messages: []anthropic.BetaMessageParam{ /* ... */ },
}
resp, err := client.Beta.Messages.New(ctx, params)
```